Every semester, a university's web editor faces the same chores in Salesforce: copy last term's announcements, revise the dates, put the new versions live, take the old ones down, and label everything so colleagues can find it.

Those tasks line up with sf-cms, a skill in the Cirra AI Salesforce Admin plugin from the Claude marketplace. The plugin's listing calls sf-cms a "Salesforce CMS content expert" and says to use it whenever the user wants to create, update, clone, publish, unpublish, tag or search CMS managed content.

In the editor's routine, copying is the clone action, revising is an update, going live and coming down are publish and unpublish, and labeling is tagging. The skill also extends to the places where content is organized: it is used to manage CMS workspaces (also called spaces), folders or channels.